The switch to the v1 endpoints in the google-cloud-sdk package of Anthropic's TypeScript SDK happened together with the addition of the organization endpoint. Both changes date from 2026-10-20 and were published as a feature in the anthropics/anthropic-sdk-typescript repository. The release that introduced the v1 endpoints and the organization endpoint to this package was 0.2.0.